**Q: I have my key for the Claude for Government Compliance API. What URL do I actually call, and how do I authenticate?**

Send a GET request to your Claude for Government host followed by the fixed path `/gateway-api/v1/compliance/activities`, and put the key in the `x-api-key` header:

```http
GET https://<claude-for-government-host>/gateway-api/v1/compliance/activities?since=<start-time>&limit=500
x-api-key: <your-compliance-api-key>
```

The Claude for Government host is the domain name in the address of your organization admin portal. If you are unsure which domain that is, your Anthropic representative can confirm it. In this example, `since` sets the earliest event time to return and `limit=500` asks for up to 500 audit events per page.